**How did Qodo end up picking Claude over other models?**

Qodo ran a comparison. It tested multiple models on real-world developer workflows, namely code generation, test creation, refactoring and issue resolution. According to Anthropic's customer story, Claude consistently delivered superior results in those tests. The story says Qodo was looking for a model that could match the rigor of human code review while operating at machine speed. Qodo Product Manager Avishay Bikowsky described a similar outcome on the SWE Bench benchmark: "For SWE Bench, we tested multiple models and Claude consistently outperformed."